**Q: New to this plugin. What's actually in the "Client Journey" that Zocks Advisor Intelligence makes, and is it something a family could see?**

The Client Journey is a dossier about one household, built by the `client-journey` skill in the Zocks Advisor Intelligence plugin for Claude. The plugin's listing calls it client-ready. Among its contents is a lifecycle timeline with five stages, marked to show where the family sits today. It also contains a relationship tree, which includes beneficiaries whom the advisor has never met. To produce one, an advisor needs the Zocks MCP connection, because the skill refuses to run without it and accepts no transcript uploads as a substitute.